**Where the `MEMORY.md` over-limit error appears**

The over-limit error for `MEMORY.md`, Claude Code's auto memory index, goes to Claude after the write. It is not printed as a banner in the terminal, so you may come across it only in the transcript. The error requires the file to cross a read limit, either 200 lines or 25KB. If Claude's write merely brings the index close to a limit, Claude Code returns a milder reminder to compact the index.